Customers of a wedding-seating planner receive a "your chart is done" email, open it, and sometimes find nothing there. The developer's script sends that email whenever the Claude Managed Agents session goes quiet.

Going idle does not always mean the agent has finished. In Managed Agents (beta header `managed-agents-2026-04-01`), the `session.status_idle` event carries a `stop_reason` object that says why the session stopped:

```
event: session.status_idle
data: {"type":"session.status_idle","id":"sevt_...","stop_reason":{"type":"end_turn"},"processed_at":"..."}
```

On `requires_action`, the agent still has work to do and the session is waiting on the client. The script must then post one of two events to `/v1/sessions/$SESSION_ID/events`: a `user.tool_confirmation` to answer a paused tool call, or a `user.custom_tool_result` with the output of a tool that the client runs. The email step should read `stop_reason` first and hold back on `requires_action`.